**How to Get Started with Zendesk MCP Bridge in Claude**

Zendesk MCP Bridge is a Claude marketplace plugin for working with Zendesk tickets: triaging them, investigating them, updating them and reporting on them. It carries live Zendesk Support workflows into Claude. Using it depends on an enrollment made on the Zendesk side.

1. **Have a Zendesk account ready.** The plugin works through the Zendesk account you already have, with the permissions that account holds.

2. **Enroll in the Zendesk Bridge Open EAP.** Enrollment is required in order to use the plugin. It is done in Zendesk Admin Center, by following the path Zendesk Admin Center > AI > External AI.

3. **Read the announcement.** The plugin's marketplace listing links to an announcement on Zendesk's support site at https://support.zendesk.com/hc/en-us/articles/11485591370650.

4. **Add the plugin.** The listing at https://claude.com/marketplace/plugins/zendesk-mcp-bridge has an "Add to Claude" link, which opens in a new tab.

Two places are involved in this setup. The Claude marketplace is where Zendesk MCP Bridge is listed and added, and Zendesk Admin Center is where the Zendesk Bridge Open EAP enrollment happens, under AI and then External AI. Adding the plugin in Claude does not remove the enrollment condition. With both done, ticket work in Claude proceeds under the user's existing Zendesk account and permissions.